# Recipe: wait for one expected output file and save it (Go)

Suppose an agent in a Claude Managed Agents session was asked to write `summary.md`, and the session has just gone idle. Output files can take a few seconds to be listed at that point, so this recipe for the Anthropic Go SDK repeats the listing before giving up.

```go
outDir := filepath.Join("session_files", session.ID)
if err := os.MkdirAll(outDir, 0o755); err != nil {
    panic(err)
}
saved := false
for attempt := 0; attempt < 5 && !saved; attempt++ {
    if attempt > 0 {
        time.Sleep(2 * time.Second)
    }
    files := client.Beta.Files.ListAutoPaging(ctx, anthropic.BetaFileListParams{
        ScopeID: anthropic.String(session.ID),
        Betas:   []anthropic.AnthropicBeta{anthropic.AnthropicBetaManagedAgents2026_04_01},
    })
    for files.Next() {
        f := files.Current()
        if f.Filename != "summary.md" || !f.Downloadable {
            continue
        }
        resp, err := client.Files.Download(ctx, f.ID, anthropic.FileDownloadParams{})
        if err != nil {
            panic(err)
        }
        data, err := io.ReadAll(resp.Body)
        resp.Body.Close()
        if err != nil {
            panic(err)
        }
        if err := os.WriteFile(filepath.Join(outDir, f.ID), data, 0o644); err != nil {
            panic(err)
        }
        saved = true
    }
    if err := files.Err(); err != nil {
        panic(err)
    }
}
```

Four details make the recipe work:

1. **Scope.** Setting `ScopeID` to the session ID, together with the `AnthropicBetaManagedAgents2026_04_01` beta, lists the files belonging to that session. `files.Err()` is inspected once the loop has finished.
2. **Two namespaces.** The listing is on `client.Beta.Files`, while the download is on `client.Files`. The response body is read with `io.ReadAll` and closed afterwards.
3. **Downloadability.** A file with `Downloadable` set to false is skipped, since a download attempt on it returns a 400.
4. **Naming.** `Filename` serves only for matching here. The agent or the uploader chose that name, so the saved copy is named after `f.ID`.

The five attempts and the two-second pause are this example's own choices.